Oliver runs analytics for a mobile game studio. When Claude in Chrome moves through his reports, it stops on each dashboard page to ask for permission, and he has to sit there approving every request.

The setting he needs is a per-site permission. If Claude in Chrome asks for permission on every dashboard page, the user can go to Settings → Permissions and enable "Always allow actions on this site". This persistent access speeds up multi-page navigation significantly.

The option is meant for trusted work tools, such as Amplitude and Mixpanel. Oliver enables it for those two analytics platforms, which his studio uses daily, and does not turn it on for sites he has no reason to trust.